Claude Fable 5.2 defaults to the `high` effort level on the Messages API. Effort is one of the Claude Platform levers that exchange cost for intelligence, and a request to this model that leaves it unset runs at `high`. Anthropic's cache duration measurement on Claude Fable 5.2, a 20-issue triage job, was run at this default.